# Design note for administrators: how managed settings govern Claude Code hooks

Managed settings are the level of Claude Code configuration that an organization's administrator controls. Two settings determine how that level interacts with developers' hooks.

## Restricting where hooks come from

`strictPluginOnlyCustomization` is a managed setting that can lock hooks to plugins and managed settings. With the lock on, hooks that developers wrote in their own settings files don't run. Skills are affected as well. A skill's frontmatter hooks survive only when the skill is a plugin skill, a bundled skill, or one placed in the managed settings directory. Any other skill still runs, but without its frontmatter hooks.

Expect questions from developers whose skill hooks go quiet. Their check is `/status`: if the `Setting sources` line includes `Enterprise managed settings`, the next move is to ask you whether `strictPluginOnlyCustomization` locks hooks.

## Keeping managed hooks on

Developers have a general pause switch. Writing `"disableAllHooks": true` in a settings file disables all hooks temporarily without removing them. They can also apply it to a single run with `--settings '{"disableAllHooks": true}'`, which outranks project and local settings. No setting disables one chosen hook while leaving it configured.

That switch stops short of your hooks. `disableAllHooks` follows the managed settings hierarchy, so a value in user, project, or local settings can't disable hooks configured through managed policy settings. Disabling managed hooks takes `disableAllHooks` set at the managed settings level and nothing else does it, so a request to pause them has to come to you.